`could not read Username for`, followed by your git host's URL, is a git error that can stop a session from starting on a Claude Code self-hosted environment (public beta, Team and Enterprise plans). It means the runner had no HTTPS credentials for that host. Either supply HTTPS credentials or, if the runner host already has an SSH key, rewrite git URLs so the clone goes over SSH. Then start the runner again and watch the failed session instead of starting a new one. If that session has failed several times, wait several minutes for the runner to log `Picked up session`.